**Amazon still turns Claude away**

Rafael, a cloud administrator at an engineering consultancy, has rechecked his role's trust policy twice. Claude still reports `injection failed` with HTTP 502 when it tries to use the firm's Amazon account.

The role is connected as an AWS role through Claude Tag's **Federated agent access**. When AWS STS refuses to issue credentials for Claude's token, CloudTrail can show an `AssumeRoleWithWebIdentity` event for the role with an error code such as `InvalidIdentityToken` or `AccessDenied`.

If no troubleshooting entry resolves the problem, Rafael contacts his Anthropic account team, and for an AWS connection the record to include is the CloudTrail event. With it go his organization name, the channel, the time of the failing request with its time zone, and the error text Claude reported. He never sends a token itself.